**Three-stage pipeline, each stage with its own rubric: when do I send stage two?**

We clean data, model it, then write a summary. My plan was to send three outcome definitions up front to a single Claude Managed Agents session.

**Answer:** Change the plan to send them one after another. A Managed Agents session (beta) supports only one outcome, meaning one rubric-graded goal, at a time. Chaining in sequence is supported. Send `user.define_outcome` for the cleaning stage, wait for that outcome's terminal `span.outcome_evaluation_end` event, and then send a new `user.define_outcome` for the modeling stage. Repeat for the summary. An end event with `result` set to `needs_revision` isn't the one to act on, because the agent starts another iteration cycle after it.